**Q: I've written a few of these agent workflows myself. Am I right that the dedupe command in anthropics/claude-code keeps Claude off the raw GitHub CLI and expects its helper agents to follow the same rule?**

You are. The notes in `.claude/commands/dedupe.md` tell Claude to use `./scripts/gh.sh` to interact with GitHub, "rather than web fetch or raw `gh`". They go further and rule out every tool beyond `./scripts/gh.sh` and the comment script, `./scripts/comment-on-duplicates.sh`. Other MCP servers and file edit are given as examples of what not to use.

The notes are headed with a reminder in parentheses: "be sure to tell this to your agents, too". Claude is therefore told to pass the tool rules along to the agents it launches while looking for duplicate issues.